The Claude API, Claude Platform on AWS, and Claude Models on Google Cloud (Anthropic managed) each offer multilingual support, Claude's ability to work in languages other than English, through two APIs. One is the Messages API and the other is Managed Agents. On these three platforms the status is Available for both APIs, and in both cases it applies to all models.